**The customer's drawing governs an adapted estimate**

When a quote line is estimated by adapting another part's model, the features and tolerances still come from one place only: the drawing the customer sent, with view and zone cited for every entry. Nothing is carried over from the drawing of the prior part. The remaining work, meaning stock, datums, setups and operations, estimator questions and cost-down ideas, proceeds just as it would in C2, the standard build-from-drawing path. These rules define Path B of the design step in the `rfq-to-quote` skill of the Claude for Manufacturing plugin from Anthropic.